**When a self-hosted worker needs no environment key**

An environment key, generated in the Claude Console, is the usual credential for the worker program that runs an agent's tools in a Claude Managed Agents (beta) self-hosted sandbox. Two platforms replace it, so that your worker proves its identity with the platform's own credentials. Those platforms are Claude Models on Google Cloud (Anthropic managed) and Claude Platform on AWS.